**The `skipLfs` option for Claude Code plugin marketplaces**

`skipLfs` is an option on plugin marketplace sources in Claude Code, Anthropic's terminal-based coding tool. It was added in version 2.1.153 and applies to two source types, `github` and `git`. The option makes Claude Code skip Git LFS downloads, and it covers both cloning the marketplace source and updating it.